**How to fetch an RBAC Role with curl**

These steps retrieve one role from the Claude API's Get RBAC Role endpoint, a beta endpoint of the RBAC Roles API that only Claude Enterprise organizations can call.

1. Store the ID of the role in a shell variable named `RBAC_ROLE_ID`. The variable fills the `rbac_role_id` path parameter, the string that tells the endpoint which RBAC Role to return.
2. Store your API key in `ANTHROPIC_API_KEY`. The request passes it as a Bearer token in the `Authorization` header.
3. Decide on the `anthropic-version` header. It is an optional string, and the command below sets it to `2026-10-21`.
4. Run the request:

```bash
curl https://api.anthropic.com/v1/organizations/rbac_roles/$RBAC_ROLE_ID \
    -H 'anthropic-version: 2026-10-21' \
    -H "Authorization: Bearer $ANTHROPIC_API_KEY"
```

5. Read the result. An example of an HTTP 200 response looks like this:

```json
{
  "id": "rbac_role_016J8xVtKpDq3Wy9ZmN2hR4s",
  "created_at": "2024-10-30T23:58:27.427722Z",
  "display_name": "Project Editor",
  "source": {
    "type": "built_in"
  },
  "type": "rbac_role",
  "updated_at": "2024-10-30T23:58:27.427722Z"
}
```

The word `type` shows up twice in that body. At the top level it is `"rbac_role"`. Inside `source`, which is an object and not a plain string, it is `"built_in"` for the role whose `display_name` is "Project Editor". The other top-level fields are `id`, `created_at` and `updated_at`.